`client.Beta.Organization.ConnectorRequests.Requesters.List` is a beta method in the Anthropic Go SDK that lists the requesters behind a connector request. It accepts a context, a `directoryConnectorID` string and an `anthropic.BetaOrganizationConnectorRequestRequesterListParams` value, then calls GET /v1/organizations/connector_requests/{directory_connector_id}/requesters. The return values are `*pagination.PageCursor[anthropic.BetaConnectorRequestRequester]` and an error. In this snippet `client` is the SDK client and `ctx` is a `context.Context`:

```go
var params anthropic.BetaOrganizationConnectorRequestRequesterListParams
requesters, err := client.Beta.Organization.ConnectorRequests.Requesters.List(ctx, directoryConnectorID, params)
```